**`org_uuid` and `compartment_uuid` condition keys**

`kms:EncryptionContext:anthropic:org_uuid` and `kms:EncryptionContext:anthropic:compartment_uuid` are the condition keys in the workspace-limited `AllowAnthropicCMEKCrypto` statement of an AWS KMS key policy for Anthropic customer-managed encryption keys (CMEK). The first carries the Anthropic organization ID and sits under `StringEquals`. The second carries workspace compartment IDs and sits under `StringEqualsIfExists`. Each value is an array.

```json
"Condition": {
  "StringEquals": {
    "kms:EncryptionContext:anthropic:org_uuid": ["<ORGANIZATION_UUID>"]
  },
  "StringEqualsIfExists": {
    "kms:EncryptionContext:anthropic:compartment_uuid": ["<COMPARTMENT_UUID>"]
  }
}
```

Every workspace using the key appears in the compartment array.